Marcus manages engineering spend for a small studio, and some of its agent sessions run for most of a working day. He would like a running figure on a wall display rather than a surprise at the end, and a colleague has been adding up numbers in a spreadsheet by hand.

The event stream of Claude Managed Agents (beta) on Amazon Bedrock already supplies a running total. Among the events from `GET /anthropic/v1/sessions/{session_id}/events/stream` is the session usage event, `BetaManagedAgentsSessionUsageEvent`. It arrives periodically, and each one is a snapshot of the session's cumulative usage and its tracked list cost.

Because each snapshot is cumulative, the display should show the newest one and replace the previous value. Summing successive snapshots would count the same usage more than once.